**Q: If a data import never completes, does the conversation give up by itself once the wait limit runs out?**

**A:** It doesn't. In async tools on the Claude Messages API, the limit (the smaller of the `wait` call's `timeout_seconds` and the wait tool's `max_wait_seconds`) covers a single wait. When it passes, you answer that `wait` call, the import's call is still in the `running` state, and Claude can call `wait` again. Giving up is your application's job: track how long the import has run and end the call early when you no longer expect it to finish.

Stretching one wait is not a free alternative. With prompt caching, a wait that outlasts the cache's lifetime loses the cache.